A chat application streams Claude's reasoning summary and answer, and the user then asks a follow-up question. Rebuilding the previous turn from the printed `thinking_delta` and `text_delta` text alone would leave out one part of the thinking block, a part that arrives at the very end of that block in the Claude API stream. That part is the signature. To carry the conversation forward with it intact, the application builds the final message using the helper in the Anthropic SDK.